A cluster's control plane, admin networks, production networks, and the network that runners sit on are ranges that sessions have no need for, so new connections to them should be blocked. The same goes for a cloud or platform metadata address outside the link-local range, except where the proxy's cloud identity depends on it. The blocks must leave open the cloud credentials endpoint and the outbound paths that the proxy uses. These rules matter because the self-hosted Agent Proxy in Claude Code does connect to private address ranges.